Tomás, a DevOps engineer at a retailer, can download his company's Claude Desktop settings without trouble, but sending an edited copy back with the same key is refused.

Both requests go to the Admin API endpoint `https://api.anthropic.com/v1/organizations/desktop_config`, which exposes the Enterprise Admin Console configuration as one JSON document. The refusal is a `403`, and it has two possible causes: the key lacks the scope (the permission chosen when the key is created) that the request needs, or the key isn't an organization-level key.

Reading requires `read:desktop_config`, and replacing requires `write:desktop_config`. A key that reads but can't write points to the first cause. Tomás asks the Primary Owner to create a key under **Organization settings > API**, in the Claude Desktop deployment's organization, with both scopes selected for a job that reads and then writes.